**The Workflow tool's smaller description in Claude Code**

The Workflow tool in Claude Code got a smaller prompt footprint in version 2.1.248. Its description is now about 1k tokens, down from 5.7k. The reference material on writing scripts was not dropped in the process. Claude Code moved it out of the tool description and into a bundled skill named `workflow-authoring`.